**Startup check before rolling a new Claude model into production**

*We swap model IDs through a config file, and twice now a deploy broke because the thinking setting didn't suit the new model. Is there anything a startup check could read to catch that?*

Have the check call the Models API on Claude Platform and read `capabilities.thinking.types` for the model. That field lists the thinking type values the model accepts, so you can compare it with the `thinking.type` in your config and fail the deploy early if your value is missing from the list. The same field is a good thing to look at whenever you debug a thinking configuration by hand, because it answers whether the model takes that type at all.